A car-wash chain's loyalty bot must look up a points balance before it answers, so on Claude Opus 5 the developer made the call mandatory. Some routes name the lookup tool, and others demand that some tool be used. On `claude-fable-5-2`, both kinds of route return a 400 error.

The cause is forced tool choice. Claude Opus 5 accepts the `tool_choice` types `any` and `tool`, while Claude Fable 5.2 rejects both:

```text
{type: "any"}        400 error on Claude Fable 5.2
{type: "tool", ...}  400 error on Claude Fable 5.2
{type: "auto"}       use this instead
```

The replacement is `auto` combined with an explicit instruction to use the lookup tool and `strict: true` on the tool, or else JSON outputs. In an organization with customer-managed encryption keys, strict tool use and JSON outputs aren't available for Claude Fable 5.2, so the code keeps `auto` and the instruction and validates tool input itself.